**`TickerInfo` and `TickerList`**

`TickerInfo` and `TickerList` are the two Pydantic `BaseModel` classes that define the structured output schema in the Claude Cookbook's LlamaIndex notebook "Multi-modal" (March 2024, Python). `TickerInfo` holds five fields describing one trade. `TickerList` names a fund and nests a list of `TickerInfo` entries. The notebook fills this schema from an image using LlamaIndex's `AnthropicMultiModal` class.

```python
from pydantic import BaseModel

class TickerInfo(BaseModel):
    """List of ticker info."""
    direction: str
    ticker: str
    company: str
    shares_traded: int
    percent_of_total_etf: float

class TickerList(BaseModel):
    """List of stock tickers."""
    fund: str
    tickers: list[TickerInfo]
```